Anthropic, and anyone who receives software that Anthropic distributes, may reproduce work contributed to claude-tag-plugins, prepare derivative works of it, publicly display and perform it, sublicense it, and distribute it, and may do the same with the derivative works. The Contributor grants these rights perpetually, worldwide and irrevocably, on a non-exclusive basis, at no charge and free of royalties. They come from the Grant of Copyright License, Section 2 of the project's Individual Contributor License Agreement v2.2.